Claude Tag's personal connectors feature, which lets Claude use a requester's own calendar, drive or CRM accounts for a request made in a Slack channel, was rolling out on Team plans when Anthropic announced it on September 24, 2026. Enterprise plans were to follow. The changelog entry labeled the feature Beta and listed Team as its account type.